**Client-side fallback entry without `speed`, step by step**

An entry with no `speed` keeps a fast mode request fast when the Claude SDK's refusal fallback middleware (client-side fallback) retries it on another model:

1. The retry is sent at `"fast"`.
2. If the fallback model has no fast mode, the result is a 400 error.
3. If the retry gets a 429 or 529 error instead, the middleware sends it one more time without `speed`.

Step 3 does not apply to an entry that sets `"fast"` explicitly, which stays fast only.